Runway (runway.team) is a connector for Claude that lets AI agents work in a team's Runway instance for mobile app releases, and its tool list has four entries about fix requests. Those entries are `create_fix_request`, `approve_fix_request`, `get_fix_request` and `get_fix_request_form_fields_settings`. Going by their names, they cover creating, approving and getting a fix request, plus getting the form fields settings.